# Design note: persistent sign-ins in Claude's built-in browser

Claude Desktop's built-in browser is separate from the person's own tabs. It sits beside the conversation, and Claude uses it to visit pages, click and complete forms in view while the person's regular browser stays theirs. Its accounts are the ones the person puts there.

## How long a login lasts

A login made in this browser carries over from one session to the next. It ends when the login expires or when the person clears browsing data. Until then, the account is available to Claude in future Cowork sessions on the same computer, not only in the task that prompted the sign-in.

Consider someone who signs in to a shopping site so that Claude can check one order. In a later Cowork session on that computer, the shopping account is still available to Claude, provided the login hasn't expired or been cleared. Sites that handle money or personal information therefore deserve a deliberate decision before signing in.

## What the import flow asks of the person

Cookie import brings many logins over at once. It begins from **Import cookies**, offered under **Stay signed in to your sites** the first time the browser opens and afterward in the browser panel's **⋮** menu. The person chooses a browser to import from and then sees a list of sites.

That list is opt-out: every site starts selected, and a site is left behind only if the person clears it before confirming. Banking, email and sign-in providers carry labels and come first in the list. On Team and Enterprise plans, the import option is hidden if an owner has turned it off.